**Do I need a wrapper around the PHP SDK to inject `authorization` and `anthropic-version`?**

*I built one for another vendor's client and was about to copy it for our bucket setup job.*

Skip it. For Admin API requests about Enterprise Frontier Safeguards (EFS, in beta) customer-owned storage, the Anthropic PHP SDK sends your credential and the `anthropic-version` header itself, and so do the other SDKs, such as Go, Java, Ruby and Rust. Your part is the environment: set `ANTHROPIC_AUTH_TOKEN` to an `org:admin` access token from an account with the admin role, and unset `ANTHROPIC_API_KEY`. The beta header is only partly automatic. The SDK sends `anthropic-beta: efs-2026-10-01` on External Storage requests, but on workspace requests that set `inference_data_privacy` you pass `efs-2026-10-01` yourself.